`thinkingTokens` is a field on the `ModelUsage` type, added in version 0.3.257 of the Claude Agent SDK for TypeScript. It is a subset of `outputTokens`, which means the thinking tokens are already counted in that larger number. The same version fixed a bug in result messages, where `usage.output_tokens_details.thinking_tokens` reported 0 instead of the session's real count.